**Does the timing of the swap matter for thinking blocks?**

*I've used Claude's API for a while and send thinking blocks back each turn. I planned to apply finished background summaries only at task boundaries.*

Timing matters, so change that plan. In background compaction (beta, `compact-2026-09-04`), the summary is written while the conversation continues, and the turns from that period are kept after the compaction block. Send the swapped history, meaning the block plus those kept turns, on the first request that follows the block's arrival. Doing so is what keeps the thinking produced during summarization valid.

In practice, look for a completed summary before each turn's request and swap right then. If you return thinking blocks on a model with preserved thinking, the thinking in kept turns remains valid only while the conditions for kept thinking hold.